A property manager sends out dozens of agreements a month and keeps losing track of which ones have come back signed. She already works in Claude and wants one tool that covers the path from blank document to signature. Propper, a plugin listed in the Claude marketplace, is described as a way to create, send and track agreements for e-signature, meaning documents signed electronically. Its listing names four jobs: generating documents from templates, placing signature fields, routing documents for signing, and monitoring their status. The last of these addresses her tracking problem, and the first three cover the work that comes before it. The plugin's page, at claude.com/marketplace/plugins/propper, has an "Add to Claude" link for adding it.